For a lab meeting, a pathology fellow wants four maps of one tissue slide in a single figure, each showing how much of one cell type every spot contains. His DestVI deconvolution, which estimates cell type proportions per spot, left columns such as `prop_T_cell` in `adata_spatial.obs`. The scvi-tools skill in Anthropic's Bio-Research plugin (anthropics/knowledge-work-plugins repository) shows the plotting pattern in its spatial reference: make a 2 by 2 matplotlib grid sized 12 by 12, then call squidpy's `spatial_scatter` once per cell type, passing each axis through `ax`, the cell type as `title`, and `show=False`.

```python
import matplotlib.pyplot as plt

cell_types = ['T_cell', 'Tumor', 'Fibroblast', 'Macrophage']
fig, axes = plt.subplots(2, 2, figsize=(12, 12))

for ax, ct in zip(axes.flat, cell_types):
    sq.pl.spatial_scatter(
        adata_spatial,
        color=f'prop_{ct}',
        ax=ax,
        title=ct,
        show=False
    )

plt.tight_layout()
```